Ambiguous, a workspace of 17 productivity apps for human-AI collaboration, names two routes by which agents can get started: CLI (command-line interface) or MCP (Model Context Protocol). Its plugin listing in the Claude marketplace says that agents can get started through either one in under a minute. The time is the listing's own claim about Ambiguous.